**We just enabled Resumable Messages. Does refusal handling change?**

*Developer mid-migration:* Our existing code resends a refused Claude request to each model in a list until one answers. We're now turning on Resumable Messages for some requests. Leave the loop alone?

*Answer:* Leave it for requests that don't use the feature, but not for those that do. A refused request that turns on Resumable Messages is an exception to the basic loop that tries each model in order. Such a request follows the separate procedure called "Refusals and fallback with Resumable Messages" instead. In practice, branch on whether the refused request had Resumable Messages turned on. Without it, the usual loop applies: same request, next model, stopping at the first `stop_reason` other than `"refusal"` or at the `reasoning_extraction` category.